# Questions about organization-wide settings for Claude Code Review and Claude Approvals

Each answer points to an activity in the Claude Compliance API feed, `GET /v1/compliance/activities`.

**We merged a policy file. Why didn't Claude Approvals start?**
Find the latest `claude_code_approvals_org_settings_updated` activity and check its required boolean `enabled`. If it is false, Approvals is blocked for the entire Claude organization, and a policy file merged later won't switch it on. If it is true, the organization allows Approvals in repositories that have a policy file, but it can still be turned off for the repository or for its GitHub organization.

**How can we tell that a repository was put under Code Review?**
Look for `claude_code_review_repository_added` (schema name `ClaudeCodeReviewRepositoryAdded`). It records a repository being added to the organization-level Claude Code Review configuration.

**Which review level does a repository get if it has none of its own?**
It uses the organization's level, reported as `review_level` in `claude_code_review_config_updated`. The stored values differ from the display names: Quick is "low", Standard is "medium" and Deep is "high".

**What if `review_level` is missing from that activity?**
No level is set for the organization, so Standard, the default, applies.

**Does a missing `verification_enabled` mean verification is off?**
Not necessarily. In `claude_code_review_config_updated`, the field states whether the verification stage of code review is now enabled for the organization. It is left out when the organization has not chosen a preference, and the default then applies.